**Is there anything official for running Claude Managed Agents sandboxes on my own Kubernetes cluster, or do I write the orchestration myself?**

Anthropic publishes a Helm chart named `cma-sandboxes`, along with its images, for this job. The chart runs one sandbox per session of Claude Managed Agents (beta) on a Kubernetes cluster that you own.

Orchestration is handled by the chart's dispatcher. This component polls the work queue of your Managed Agents environment and gives each session a pod of its own, so you don't write the code that claims work and starts pods.

The chart isn't tied to one cloud. It runs on Google Kubernetes Engine (GKE), Amazon EKS, and other clusters.